# How to send one ticket through a pinned Claude Managed Agents session (Python)

These steps follow the Claude Cookbook tutorial on prompt versioning and rollback, published April 7, 2026. It requires Python 3.11+, `anthropic>=2.0.0` and an Anthropic API key in `ANTHROPIC_API_KEY`, and its default model is `claude-sonnet-5-5`. The code assumes that `AGENT_ID` holds the ID of an existing agent and `prompt` holds the ticket text.

**1. Create an Environment.** This is the container template that the agent runs in. Keep its `id`, because the session takes it as `environment_id`.

```python
import time
from anthropic import Anthropic

client = Anthropic()
env = client.beta.environments.create(name="ticket-triage-env")
```

**2. Open a session on an exact version.** The dictionary form of `agent` pins the version. A plain string, `agent=AGENT_ID`, would run whichever version is latest.

```python
session = client.beta.sessions.create(
    agent={"type": "agent", "id": AGENT_ID, "version": 1},
    environment_id=env.id,
)
```

**3. Send the ticket as a `user.message` event.**

```python
client.beta.sessions.events.send(
    session.id,
    events=[{"type": "user.message", "content": [{"type": "text", "text": prompt}]}],
)
```

**4. Wait for the session to go idle.** Poll the event list once per second until the last event is `session.status_idle`, and give up after 60 seconds.

```python
deadline = time.time() + 60
while time.time() < deadline:
    events = client.beta.sessions.events.list(session.id).data
    if events and events[-1].type == "session.status_idle":
        break
    time.sleep(1)
else:
    raise TimeoutError(f"session {session.id} did not idle within 60s")
```

**5. Collect the reply, then archive the session.** The agent's words are in events of type `agent.message`, spread over `content` blocks whose `text` values are joined.

```python
agent_events = [e for e in events if e.type == "agent.message"]
reply = "".join(b.text for e in agent_events for b in e.content)
client.beta.sessions.archive(session.id)
```